**Confirming that an alias mapping took effect**

After mapping an unrecognized model ID to a Claude model with `behavesAs` in Claude Desktop on third-party (3P), an administrator can verify that the picker accepted the mapping. Open **Help > Troubleshooting > Generate Diagnostic Report**, choose **Export to file**, and look inside the `.zip` file that gets saved. The sign of success is `(the picker offers that model's options)` on the `behavesAs` line for that entry, which is found in `model-selection.txt`.